**Unused tools still take up room in every model request**

An agent that calls three tools from an MCP (Model Context Protocol) server but has dozens enabled can pay for the extras on self-hosted Claude Managed Agents. Since version 0.20.0, as much as 256 KiB of additional schema data can travel with each model request. Costs can rise, and the session ends if a request no longer fits the context window. Enabling just the needed tools limits that added content, which consists of MCP tool input schemas.